An agent that aims for maximum thoroughness still runs within fixed bounds in Anthropic's Python orchestration mode example, one file that fans Claude API work out to parallel subagents using `claude-opus-5-6` at `xhigh` effort. In a normal run a subagent gets up to 15 turns (`MAX_SUBAGENT_TURNS`) and the main loop up to 30 (`MAX_MAIN_TURNS`). Time and output have limits of their own:

```python
REQUEST_TIMEOUT_SECONDS = 600
BASH_TIMEOUT_SECONDS = 60
TOOL_RESULT_MAX_CHARS = 8000
```